A university administrator has been judging his Claude Enterprise rollout by hallway conversation. The admissions office loves it, nobody has heard from facilities, and he suspects the loudest voices are skewing his picture. He can replace the anecdotes with Claude Enterprise analytics, which come in three forms: the dashboard, Analytics chat and the Analytics API. These report what members actually do with Claude. The numbers mean little alone, so he reads them against his rollout objective, the statement of what success looks like for his organization. The question he brings to them is whether adoption is spreading across the university or stalling in a few groups. The numbers show that Claude is being used, not what that use produced, so he still pairs them with the outcomes of the work itself.